# Which delete request fits your platform?

Delete a Telemetry Destination, a beta organization endpoint of the Claude API, removes a telemetry destination (a target that receives spans) along with its workspace list. The operation is `DELETE /v1/organizations/telemetry_destinations/{destination_id}`, but the host and the credentials depend on where you use Claude.

**If you call the Claude API directly**, send the request to `api.anthropic.com` with your API key as the bearer token:

```bash
curl https://api.anthropic.com/v1/organizations/telemetry_destinations/$DESTINATION_ID \
    -X DELETE \
    -H 'anthropic-version: 2026-10-21' \
    -H "Authorization: Bearer $ANTHROPIC_API_KEY"
```

**If you use Claude Platform on AWS**, the host contains your AWS region, and the request is signed with AWS SigV4 using your access key and secret key. It also carries a session token and a workspace ID as headers:

```bash
curl https://aws-external-anthropic.$AWS_REGION.api.aws/v1/organizations/telemetry_destinations/$DESTINATION_ID \
    -X DELETE \
    -H 'anthropic-version: 2026-10-21' \
    --aws-sigv4 "aws:amz:$AWS_REGION:aws-external-anthropic" \
    --user "$AWS_ACCESS_KEY_ID:$AWS_SECRET_ACCESS_KEY" \
    -H "x-amz-security-token: $AWS_SESSION_TOKEN" \
    -H "anthropic-workspace-id: $ANTHROPIC_AWS_WORKSPACE_ID"
```

**If you use Google Cloud (Anthropic managed)**, the host is `claude.googleapis.com`, the URL includes your project before the endpoint's path, and the bearer token is an access token printed by gcloud:

```bash
curl https://claude.googleapis.com/v1/projects/$ANTHROPIC_GOOGLE_CLOUD_PROJECT/locations/global/claudeOrganization/invoke/v1/organizations/telemetry_destinations/$DESTINATION_ID \
    -X DELETE \
    -H 'anthropic-version: 2026-10-21' \
    -H "Authorization: Bearer $(gcloud auth application-default print-access-token)"
```

All three commands share the `DELETE` method, the `anthropic-version: 2026-10-21` header and the trailing path `/v1/organizations/telemetry_destinations/$DESTINATION_ID`. The choice among them comes down to an Anthropic API key, AWS signing credentials or a gcloud token. Whichever command you run, the destination can't be brought back afterward.